The discovery filter in Claude Code decides which entries from a gateway's `/v1/models` response are kept for the `/model` picker. An entry passes when its `id` contains `claude` or `anthropic` anywhere in the string, matched case-insensitively, and the rest are ignored. Provider-prefixed IDs such as `vertex_ai/claude-sonnet-4-6` and `bedrock/anthropic.claude-sonnet-4-5` pass. Before v2.1.223, the `id` had to begin with `claude` or `anthropic`, which hid provider-prefixed IDs.